**`Your message was too long to send to Claude in full`**

The Claude Code notice `Your message was too long to send to Claude in full, so it was saved to a file for Claude to read.` means that the message did not go to Claude whole. Claude Code wrote it to a file for Claude to read instead. The user's follow-up is to check that Claude's answer covers everything the message asked for.